**Why the logged response is blank**

Every time Claude Code calls the model, Hana's add-on writes a log line. The response text in that line is always empty, even though the conversation works normally.

Nothing is broken. Her mod (a Claude Code plugin with hooks) uses an `http.fetch` hook on Claude Code's own requests, the ones whose `next.origin` is `{ plugin: 'engine', tier: 'core' }`. On those events, the `value` that `next(e)` resolves to has `value.isStreaming` set to `true`, because Claude Code reads the response body itself. As a result, `value.text` is empty. Hana should log `value.status` and `value.headers` instead.

If she later wants to answer a request with her own `text`, the hook returns a `value` without `isStreaming`.

These events and fields require Claude Code v2.1.321 or later. Where the built-in guard is loaded, her hook doesn't get them unless the mod counts as her organization's.